**The MCP connector as an outbound route from a sandbox**

The MCP connector is one of the Claude API features that contact other servers, which makes it relevant to self-hosted Claude Managed Agents (beta) sandboxes. Code running in a sandbox can call `api.anthropic.com` with a Developer API key of its own, then use such a feature to move data out. The `cma-sandboxes` Helm chart for Kubernetes doesn't stop this. Its controls determine the hosts that a sandbox can connect to, and they don't govern the content sent to those hosts.